Dmitri runs QA for a game studio. His Linear agent writes useful comments, but he wants it to do things in Linear or GitHub as well as reply.

The MCP tools extension of the Linear × Claude Managed Agents quickstart (anthropics/claude-quickstarts) covers this, with Linear or GitHub MCP as the examples, so that the agent can act. It takes three changes. First, add `mcp_servers` and `mcp_toolset` to the agent file, `agents/linear-assistant.md`. Second, put the credential in a vault file, `vaults/<name>.yaml`, which the `ant apply` command manages from ant 1.34. Third, pass `vault_ids` on the session. The exact shapes are in the `/claude-api` skill's `shared/managed-agents-*.md` docs, and the quickstart's `CLAUDE.md` places this work after the base bridge is running.